# Annotated terminal session: rerunning MCP tunnel setup on Docker Compose

The commands below come from the first host of a Claude Enterprise MCP tunnel on Docker Compose, run in the deployment directory. The setup component issued this install's server certificate, the first host's `.env` already has the corrected `TUNNEL_ID`, and an Owner has provided a setup token for the correct tunnel. Research preview tunnels need release 3.0.0 or later for these steps.

The operator deletes the domain that setup stored at its first run:

```bash
sudo rm data/tunnel-domain
```

Setup must follow immediately. Because this operator has a setup token, the command prompts for it:

```bash
(
  printf 'Setup token: '; read -rs API_TOKEN; echo
  export API_TOKEN
  docker compose run --rm -T -e API_TOKEN setup </dev/null
)
```

An operator with no setup token for the correct tunnel would run only `docker compose run --rm -T setup`.

Setup writes its certificate authority (CA) and the proxy's server certificate to `data/`. If a CA is already there, setup keeps it. A successful log closes with this line:

```text
init completed successfully
```

The remaining work goes in this order:

1. Apply the change on the first host.
2. Correct `.env` on each host added from this one. The ID is new here, so each of those hosts also gets a connect token.
3. Copy the new certificate to those added hosts. The copy step applies the change on them.

One more check involves an Owner. If this install's CA fingerprint shows as revoked under **Certificates** on the correct tunnel, replace the setup-created CA right away. Record the old fingerprint for the later steps that compare fingerprints and revoke credentials on the wrong tunnel.